Dreaming and MCP tunnels sit at a narrower release stage than the rest of Claude Managed Agents. The overall product is in beta and works with cloud or self-hosted sandboxes without an application, while these two features are in a more limited research preview within that beta. Enabling them takes an access request, submitted through the form at https://claude.com/form/claude-managed-agents.